**The Edit scheduled task dialog**

The **Edit scheduled task** dialog changes the name, prompt, repositories, environment, connectors, or triggers of a Claude Code cloud scheduled task (formerly a routine, in research preview). Open it from the task's detail page through the menu next to the task's name, choosing **Edit**. To add a trigger, click **+** in the **Trigger** row. Edits apply when you click **Save changes**, with one exception: API token actions take effect immediately, without that click.